An overnight job has nobody watching it, so a Claude Managed Agents tool call that pauses for a decision during such an unattended run should be denied. Otherwise the decision can come from asking a person or from the developer's own rule. That logic is application code, supplied by the developer who uses the Anthropic Java SDK's beta streaming calls, and in the snippet below it is the function `approve(event)`.

```java
var result = approve(event)
    ? BetaManagedAgentsUserToolConfirmationEventParams.Result.ALLOW
    : BetaManagedAgentsUserToolConfirmationEventParams.Result.DENY;
```